**Q: Create an RBAC group via API: which endpoint, and how does it get labeled?**

A: Call Create RBAC Group, one of the Claude API's beta Organization endpoints:

```
POST /v1/organizations/rbac_groups
```

This creates an RBAC (role-based access control) Group in the Claude Enterprise tenant. A group created through the API has the source type `"direct"`. Source type indicates where a group came from; groups provisioned by an identity provider have source type `"scim"` instead. The distinction matters for later changes, because a `"scim"` group's name and membership cannot be modified via the API. A `GET` to the same path lists the RBAC Groups in the tenant.